**Q: If Claude Code can write my Claude API integration for me, why would I bother learning the API at all?**

Claude Code can indeed be used to build with the Claude API. The catch is review: you still need to know what good code looks like in order to check the code that an agent writes for you. The Claude Academy course Claude Platform 101 has a standalone lesson on this, "Building with Claude Code", which uses the TypeScript SDK (`@anthropic-ai/sdk`) with Node and npm. The rest of that course gives you the background to do the review.